A field sales manager starts Claude Cowork tasks from his phone between client visits and wants to know what must be running back at his desk for Claude to reach websites. His company, on an Enterprise plan, has enabled both the Cowork built-in browser and the Claude in Chrome extension.

The answer depends on the Preferred browser toggle in Settings > Cowork, which also governs Cowork sessions on web and mobile, on Team and Enterprise plans alike. If he prefers the built-in browser, the session uses it when the Claude Desktop app is open and online. If he prefers Claude in Chrome, the session uses the extension. In that case the web or mobile session must be connected to a desktop, but the app doesn't have to be open.